A settings screen in a screenplay-feedback app shows a badge reading "Never stored, no exceptions." The developer added it when the company's Claude API organization got zero data retention (ZDR), and a colleague now questions the last two words.

The colleague is right. Two cases apply regardless of arrangement, whether the organization has ZDR or HIPAA readiness. Anthropic may retain data where the law requires it, and it may retain data that its automated trust and safety systems have flagged. When a chat or session is flagged, Anthropic may keep the inputs and outputs for up to 2 years.

An accurate badge says that, for ZDR-eligible features, prompts and responses are not stored at rest after the API response is returned, except where needed to comply with law or combat misuse. The 2-year maximum for flagged conversations belongs in the text behind the badge.